**`invalid_client` and `invalid_request` on a token refresh**

`invalid_client` from `auth.claude.com` says your client assertion failed. The assertion is the JWT from your identity provider that authenticates your app, and you check it against the required client assertion claims. `invalid_request`, or a similar error, says the request itself needs correcting. In Linked billing (Claude Platform OAuth, beta), both belong to the group of `4xx` responses other than `429` and `invalid_grant`. These revoke nothing, so the customer's refresh token can be resent once the cause is fixed.